Marisa runs the office for a small landscaping firm. A colleague at a trade meetup mentioned an add-on for Claude that tidies up tools that already work, but Marisa could only remember that it had a question for a name and something to do with a "Refiner." She wanted to find it and know who made it before trying it.

The add-on is What If the Refiner Built This, a plugin listed on the Claude marketplace at claude.com/marketplace/plugins/what-if-the-refiner-built-this. Its author is Lex from SigmaStudioz. The listing shows that the plugin includes a single skill, named `what-if-the-refiner-built-this`, so the plugin and its one component share a name. To get it, Marisa opens that page and selects the "Add to Claude" link, which opens in a new tab.